Activity Feed records and Security posture attestations in claude.ai are stored separately. The feed can hold an entry showing who attested to a security control, and that entry never contains the attestation's comment, the written answer saved with it. Four actions leave the entry in place: clearing the attestation, replacing the attestation, deleting the account, and deleting the organization.